**Legacy ZDR plus a BAA: what the Console asks**

Legacy Zero Data Retention (ZDR) and a Business Associate Agreement (BAA) with Anthropic together change the setup flow for Enterprise Frontier Safeguards (EFS, beta) on Claude Platform. If an organization that already has EFS access holds both, the Claude Console displays a checkbox about protected health information. The checkbox is required, and it returns each time EFS is turned on for a workspace, so it is not a one-time step for the organization.